**Q: Need a monthly-style report from Windsor.ai for Local Business. Which command?**

There are two in the Windsor.ai for Local Business plugin for Claude, and each covers the last 30 days. `/local-report` is the location report. It gives Google Business Profile views on Search and Maps, calls, direction requests, website clicks, top search keywords, new reviews and unanswered reviews per location. `/social-report` is the organic social report. It spans Instagram, Facebook Pages, LinkedIn Pages, Threads, TikTok and YouTube, and includes the best posts per platform. Pick the first for how locations perform on Google and the second for how the business's organic social accounts perform.